**Changes that pass without a stop**

Upgrading the interpreter, switching SDK versions or modifying something under `node_modules/` is not in itself detected when the eval runner starts in a `/claude-api hillclimb` loop on a Claude-powered app. The same holds for editing a helper file that was never added to `harness_paths` in `_state.json`. All of these lie outside what is hashed by the scaffold's harness-integrity gate, the check that stops a run when approved harness files have changed.